**Q: In a big retailer, who owns which parts of a shared commerce agent?**

Ownership follows the systems, according to Anthropic's "A guide to the anatomy of effective commerce agents" (September 2, 2026). Every skill (a procedure the agent learns) and every tool has a single owner team. In the guide's example, pricing owns the promotion tools and the pricing skill, while care owns the order and returns tools and the customer-care skill. The shared prompt is handled in two parts: a single platform-level owner is responsible for the common parts, and a domain owner is responsible for the domain-specific portion.